**Refresh tokens are left out of the Managed Agents exchange**

Refresh tokens should not be issued by an authorization server that accepts Claude Managed Agents workload authorization grants. In this beta flow, Anthropic posts a grant, a short-lived JWT identifying an agent and its organization, and the server answers with a bearer access token for an MCP server. When that access token needs renewing, Anthropic signs a new grant. The response does have to carry `expires_in`, which lets Anthropic renew before the current token runs out.